**Does each array on a chat message have a prefix of its own?**

*My mental model of the Compliance API: `files` means `claude_file_`, `generated_files` means `claude_gen_file_`. One to one, right?*

No, the same prefix can turn up in more than one array. In Anthropic's example Get chat messages response (Claude Enterprise), the user message's `files` lists `claude_file_01UaT9wBcDfGhJkLmNpQrSv7`, and the assistant message mixes both prefixes (entries trimmed):

```json
"generated_files": [
  {"id": "claude_gen_file_01TbR8wAcCeFhJkLnPqStUvX", "filename": "requirements_summary.csv"},
  {"id": "claude_file_01Qm7RzKdTgWnYbVx3HcLpE5", "filename": "requirements_tracker.xlsx"}
]
```

A `claude_file_` prefix therefore can't tell you which array an entry came from, and choosing a download endpoint from it is a mistake. Both the CSV and the XLSX above go to the content endpoint for `generated_files`.